Discretion, user control and keeping credentials out of view are the three principles Anthropic names for its proactive agent. Discretion applies both to the user's own information and to what others share in connected apps, and a new classifier supports it by checking drafted messages before sending. Control means the user remains in charge of what is done for them. The third principle is a design goal: the agent should not see passwords typed into its sign-in form, browser cookies or connected apps' sign-in tokens. Anthropic built Claude Duet on these three.